Missing descriptions, wrong state types, twin select options and status kept in selects are all construction problems that can appear in a Fibery workspace, as are Spaces and databases that are copied, empty or made for testing. A component of the Fibery plugin for Claude looks for these issues when it checks the health of a workspace or Space, according to its listing on claude.com. The component is named `fibery-health`.